A RAG (Retrieval-Augmented Generation) application may have some content fetched in advance and look up the rest through a custom tool as the conversation proceeds. The Claude Messages API supports this without forcing a choice: one answer can carry citations to a pre-fetched product overview and to a pricing page that a tool returned later. The approach is to mix the two delivery methods for `search_result` blocks, placing some in a user message and others in a `tool_result`, all with citations enabled.